**Q: If I mess up the key setup, will the MCP Inspector quietly start saving my secrets unencrypted?**

No. In MCP Inspector v2, the file secret store fails loudly in these cases: it refuses to read or write instead of dropping back to plaintext. The refusal happens when:

- the key file is missing, unreadable or empty
- `MCP_INSPECTOR_SECRET_KEY_FILE` is set to an empty value
- `MCP_INSPECTOR_SECRET_KEY` and `MCP_INSPECTOR_SECRET_KEY_FILE` are both set

Supplying no key at all is a different situation. On a host where the OS keychain can't be reached, the Inspector then stores secrets in a plaintext `~/.mcp-inspector/secrets.json` automatically.